**`response.container.id` and `response.container.expires_at`**

`response.container` describes the code execution container used during Programmatic Tool Calling (PTC), where Claude's code invokes tools through the beta messages API of the Claude API. In the Claude Cookbook's Python tutorial of November 24, 2025, the agent reads `response.container.id` after each response to track the container, and `response.container.expires_at` gives its expiration. If the container has expired, the workflow must be restarted.

```python
if hasattr(response, "container") and response.container:
    container_id = response.container.id
    if hasattr(response.container, "expires_at"):
        print(f"[Container] Expires at: {response.container.expires_at}")
```